Server-managed settings from the admin console are the usual way to get a Claude Code `availableModels` model allowlist into cloud sessions, yet running in the cloud doesn't guarantee delivery. One kind of cloud session never gets those settings, so the console's list of permitted models has no path to it. The managed settings file in a runner image is still read when the session runs in a self-hosted environment on the organization's compute. The sessions with this exception are Claude Tag sessions.